**Trimming a prompt before Claude receives it**

To have Claude and any later handlers see a trimmed prompt, a Claude Code mod has to alter the event on its way through. This result holds for a prompt typed as plain text. The mod's hook spreads the event `e` into a new object, replaces the `text` field, and hands the copy to `next`, the function that calls the following handler. Passing a changed copy onward like this is called rewriting an event, and here the event is `prompt.submit`. In JavaScript:

```javascript
on('prompt.submit', async ($, e, next) => {
  return next({ ...e, text: e.text.trim() })
})
```